Belonging to several Claude Console organizations adds one choice to a profile's first sign-in with the `ant` CLI: the browser asks for the organization, then for the workspace. That workspace limits what you can reach, because the issued token is scoped to it and resources elsewhere aren't visible to the CLI. If you already know the workspace's ID, you can select it directly on the command line and bypass the workspace picker with `--workspace-id`, as in `ant auth login --workspace-id wrkspc_01...`.